A network engineer stands up a telemetry collector, and test exports from a server succeed. Once analysts use Claude in Excel, nothing arrives.

Claude for M365 exports from each user's browser. The task pane at `https://pivot.claude.ai` posts straight to the custom OpenTelemetry collector, which makes every export a cross-origin request. The browser first sends an `OPTIONS` preflight, and the endpoint must answer it with `Access-Control-Allow-Origin` covering the pane's origin and `Access-Control-Allow-Headers` covering `Content-Type` plus any headers she configured. With an `Authorization` header configured, the preflight response would include:

```
Access-Control-Allow-Origin: https://pivot.claude.ai
Access-Control-Allow-Headers: Content-Type, Authorization
```

Answering the preflight is only half of the requirement. The response to the `POST` itself must return the same `Access-Control-Allow-Origin` header.